**Does an audit key see what people actually wrote to Claude?**

*New Claude Enterprise admin here. I'm about to hand someone an Enterprise Admin API key with `read:org_audit`. I figured it shows only settings and member lists. Right?*

It can show much more than that. Where the Compliance API is enabled, a key holding `read:org_audit` reads members' content: their chats, files, projects, artifacts and session transcripts. This follows from the scope's coverage, which includes every read endpoint of the Compliance API along with reads in several other APIs.

So check whether the Compliance API is turned on before you share the key. If it is, the holder can read members' conversations and files. If the person needs only to list members and invites and to read roles, `read:members` is the scope that does that.